Customer opinions arrive through support tickets, transcripts of sales calls, app reviews, NPS and CSAT surveys, and Slack. To put a question to Claude about what customers say across all of those channels, a user connects Enterpret, which keeps that feedback unified in the user's Enterpret customer context graph.